**Hiding a Claude Code skill without touching its `SKILL.md`**

Sometimes a skill should be less visible, either in the list Claude sees or in `/` autocomplete, while its `SKILL.md` file stays as written. Claude Code supports this with an object, keyed by skill name, in a user, project, local, or managed settings file. Until you add it, all skills count as `"on"`. Skills from marketplace-installed plugins ignore it, so use `/plugin` for those. The object's key is `skillOverrides`.

```json
{
  "skillOverrides": {
    "legacy-context": "name-only"
  }
}
```